**Q: I have an afternoon to cut costs on a tool-heavy Claude API agent. Caching or programmatic tool calling first?**

Start with prompt caching, which stores a repeated request prefix, because it takes one line of Python on your tools list:

```python
TOOLS[-1]["cache_control"] = {"type": "ephemeral"}
```

In a Claude Academy demo recorded in September 2026 on `claude-sonnet-5`, caching 14 tool definitions (3,305 tokens) cut the total input cost of eight questions from $0.0554 to $0.0154. Results may differ on newer models.

Next, test programmatic tool calling, where Claude writes a script that calls your tools. Run some of your usual traffic with and without `allowed_callers`, the field marking tools the script may call, then compare each run's billed input tokens.